**Working with /v1/organizations/external_keys from Go**

Creating, fetching, updating, listing, deleting and validating an organization's external keys all happen at endpoints under /v1/organizations/external_keys. The Anthropic Go SDK collects these six operations in one beta service, reached through `Beta` and then `Organization`: `client.Beta.Organization.ExternalKeys`. The matching method names, in order, are `New`, `Get`, `Update`, `List`, `Delete` and `Validate`. In this example, `body` is an `anthropic.BetaOrganizationExternalKeyNewParams` and `externalKeyID` is a string.

```go
created, err := client.Beta.Organization.ExternalKeys.New(ctx, body)
result, err := client.Beta.Organization.ExternalKeys.Validate(ctx, externalKeyID)
deleted, err := client.Beta.Organization.ExternalKeys.Delete(ctx, externalKeyID)
```